# Reading `list` signatures in the Anthropic Python SDK

A `list` method in the Anthropic Python SDK can be described by three things: whether it needs a parent ID, which path it requests, and which page type wraps the items. Four methods show the range. In each signature, `**params` stands for keyword parameters.

Some lists need no parent. `client.organization.academy.enrollments.list(**params)` returns an organization's Academy enrollments. It requests GET /v1/organizations/academy/enrollments and wraps the items as `SyncPageCursor[AcademyEnrollment]`.

Other lists belong to one object, whose ID comes first. The shares of an organization plugin come from `client.organization.plugins.shares.list(plugin_id, **params)`, which fills the ID into GET /v1/organizations/plugins/{plugin_id}/shares and returns `SyncPageCursor[PluginShare]`. In the beta namespace, the versions of a Managed Agents agent follow the same pattern: `client.beta.agents.versions.list(agent_id, **params)` requests GET /v1/agents/{agent_id}/versions. Each item there is typed as an agent, so the return type is `SyncPageCursor[BetaManagedAgentsAgent]`.

The page type is not uniform. `client.beta.models.list(**params)`, also beta, requests GET /v1/models and returns `SyncPage[BetaModelInfo]`, with `SyncPage` in place of `SyncPageCursor`. Its single-item partner, `client.beta.models.retrieve(model_id)`, requests GET /v1/models/{model_id} and returns one `BetaModelInfo`.

```python
def gather(client, plugin_id, agent_id):
    return {
        "enrollments": client.organization.academy.enrollments.list(),
        "shares": client.organization.plugins.shares.list(plugin_id),
        "versions": client.beta.agents.versions.list(agent_id),
        "models": client.beta.models.list(),
    }
```

Three of these four values are `SyncPageCursor` objects, and `"models"` is a `SyncPage`.